Paying for Claude through an AWS account does not require AWS to run the models. One arrangement leaves operation with Anthropic, so inference happens on Anthropic-managed infrastructure, while AWS handles who may call the API and how usage is charged. Callers authenticate with SigV4 signatures or an API key, permissions come from IAM, and charges flow through AWS Marketplace. This commercial arrangement for billing and access is named Claude Platform on AWS.